**Where's the setting for how often `/claude-api hillclimb` checks in with me? I only saw a question about rounds.**

That question is the setting. A single choice covers both the stopping condition and the check-in cadence, and it has three options: until plateau (recommended), one round at a time, or N rounds, where you type N. Between check-ins the loop runs autonomously.

The question comes with the size of one full pass over the eval set: N cases × R reps (repeated runs of each case) on the chosen model, plus a rough duration in minutes. Weigh the options against that figure, since it tells you about how long each round's eval run takes and how long you will wait before the next report.